# Briefing: MCP events in Claude Code (beta)

**What was announced.** On December 15, 2026, the Claude changelog published an entry titled "MCP events are now in beta in Claude Code." MCP stands for Model Context Protocol, and the entry concerns events that MCP servers can offer. Anthropic framed the release as a test, writing: "We're testing a way for Claude Code to react to events from MCP servers, and we'd like your feedback." The changelog listed the entry under the feature Plugins, the department Engineering and the account type Individual.

**What the feature does.** Claude Code can now subscribe to events from an MCP server, provided that the server offers events. Once an event arrives, Claude can act on it. The example Anthropic gives is a build finishing: the event reaches Claude Code through the subscription, and Claude can respond to it. The condition matters, because the ability to subscribe applies to MCP servers that offer events.

**Who can use it.** The beta is available on three plans: Pro, Max and Ultra. It is also opt-in, so being on one of those plans makes a user eligible, but the user still has to choose to turn the feature on.

**Status.** As of the December 15, 2026 announcement, MCP event subscriptions carry the Beta label and are described as something Anthropic is testing.